**Got `prefix_binding_mismatch` in `input_transformations`. Which part of the request do I diff?**

Take the `path` of the first entry, for example `messages.1.content.0`. Compare `system`, `tools`, and the `messages` up to that position with the conversation as it stood when Claude produced that thinking block. The reason code means that the content ahead of the block no longer matches what the block recorded, so the change sits somewhere before it.

There is a shortcut: when every thinking block in the history shows up in the list, check `system` and `tools` first. The `input_transformations` array comes back on Claude API responses from models that support thinking when you send the beta header `thinking-binding-controls-2026-08-01`.